Output that follows a team's brand or writing conventions will probably take a few rounds to get exactly right, Anthropic cautions. The starting material can be the guidelines themselves, pasted into the request, or the team's best existing decks supplied as examples to match. A Google Drive folder that Claude reaches through a connector is one place such decks can live. Anthropic lists this under giving a house style to Claude Opus 5.5.